# Reference card: which identifier fills which slot in EFS on Amazon Bedrock

Platforms that offer Enterprise Frontier Safeguards (EFS, which keeps retained prompts and responses in customer-controlled storage) to their end customers on Amazon Bedrock handle several similar-looking identifiers. Each EFS end customer has a Bedrock project and a linked user profile that identifies them to Anthropic.

**Project ID (for example `proj_abc123def456`)**

- The Messages API takes it in the `anthropic-workspace-id` header.
- `InvokeModel` takes it in the `X-Amzn-Bedrock-ProjectIdentifier` header.
- `Converse` takes it as `projectIdentifier` in the body.
- An AWS SDK takes it as `projectIdentifier`.

**User profile ID (starts with `uprof_`)**

- Messages and `InvokeModel` expect `user_profile_id` in the body.
- `Converse` expects it within `additionalModelRequestFields`.

Streaming versions of all three APIs use the same slots as their non-streaming forms.

**Anthropic SDK, Python.** With the latest version and its Bedrock package installed, `AnthropicBedrock` follows the `InvokeModel` rules, since that is the API its `bedrock-runtime` client calls. The workspace ID argument of the SDK does not identify the project.

```python
from anthropic import AnthropicBedrock

message = AnthropicBedrock(aws_region="us-east-1").messages.create(
    model="us.anthropic.claude-fable-5-2",
    max_tokens=128,
    messages=[{"role": "user", "content": "Hello"}],
    user_profile_id="uprof_011CZkZCu8hGbp5mYRQgUmz9",
    extra_headers={"X-Amzn-Bedrock-ProjectIdentifier": "proj_abc123def456"},
)
print(message.content)
```

**Storage identifiers.** The `--storage-configuration` option of `aws bedrock put-project-data-retention-storage`, which saves a bucket and key on a project, needs two ARNs and one account ID:

| Key | Value | Example |
| --- | --- | --- |
| `kmsKeyArn` | ARN of the KMS key | `arn:aws:kms:us-east-1:111122223333:key/1234abcd-12ab-34cd-56ef-1234567890ab` |
| `s3BucketArn` | ARN of the bucket | `arn:aws:s3:::amzn-s3-demo-bucket` |
| `s3BucketOwner` | ID of the account that owns the bucket | `111122223333` |